**Q: I called `prewarm()` and it resolved, but my SessionStart hook never fired and my stdio MCP server isn't running. What did it actually warm up?**

It started the Claude Code process and left some steps for later. In the TypeScript Agent SDK, the alpha `prewarm()` function (v0.3.282 or later) creates a spare process with no session yet, and four things wait until you call `claim()`:

- moving to the working directory you pass to `claim()`
- running SessionStart hooks
- starting stdio MCP servers
- loading CLAUDE.md and git context

What you observed is therefore expected between the two calls. The deferred steps don't happen before the claim:

```typescript
import { prewarm } from "@anthropic-ai/claude-agent-sdk";

const spare = await prewarm({ options: { maxTurns: 3 } });

const claimedQuery = spare.claim({
  prompt: "What files are here?",
  options: { cwd: "/path/to/project" },
});
```